Code execution offers a way for Claude to process data files, and Anthropic tested it on a data task of 25 questions. The score rose from 7 correct to 25 of 25, the work ran faster, and cost fell by 92%. One condition matters when quoting that saving: it was measured with prompt caching off.